A certificate's fingerprint, its timestamps and the tunnel it belongs to all come back in one response when an MCP tunnel certificate is retrieved through the Claude Admin API. In the sample 200 body, the timestamps are `created_at`, `expires_at` and `archived_at`, alongside `fingerprint`, `tunnel_id`, `id` and `type`. The return type is called `BetaOrganizationTunnelCertificate`, and the endpoint producing it is Get Tunnel Certificate, now deprecated in favor of `/v1/tunnels` on the Claude API and awaiting removal after a migration window.